Route setters at a climbing gym will spend long sessions with a Claude assistant planning new walls. The developer has a working opening request, with instructions about grades and a tool that checks the hold inventory, and asks what it needs so that the server remembers the session.

It needs one field. In message threads, a beta feature of the Claude Messages API, the first call is a create request: the full `messages`, `system` and `tools`, exactly as without a thread, plus this in the body:

```json
"thread": {"type": "create"}
```

The request goes to `POST /v1/messages` with the beta header `message-threads-2026-08-12`. The API stores the conversation, Claude's reply included, under the `id` of the response. The developer saves that `id` for the next turn. Storage is best-effort, so the app keeps its own copy of every message too.